A game studio already reaches its build-status server from claude.ai and is now setting up a second, separate install. The platform team has also copied the vendor images into its own registry. The engineer wonders which settings carry over and which change.

For an MCP tunnel in Claude Enterprise deployed with Docker Compose, the `.env` file in the deployment directory answers both questions. When the new install belongs to a tunnel that already exists, `TUNNEL_ID` and `TUNNEL_DOMAIN` keep the same values as that tunnel. The image variables follow a separate rule that holds for any install, first or later: if the release was copied to a private registry, `PROXY_IMAGE` and `TUNNEL_CLIENT_IMAGE` must contain the addresses of the copies in place of the `us-docker.pkg.dev/anthropic-public-registry` addresses. The studio's engineer reuses the ID and domain and points both image variables at the team's registry.